An architecture firm's specification checker runs on Claude Opus 5.5 at $4 input and $20 output per million tokens (MTok). The developer is asked to shortlist one pricier and one cheaper alternative from the current lineup, without giving up room for huge project files.

Claude Fable 5.2 and Claude Sonnet 5.6 both qualify on size, each with a 1M context window and 128K max output. Each also has adaptive thinking always on, so the model decides how much to think, steered by the effort parameter.

They differ elsewhere. Claude Fable 5.2 costs $8 / $40 per MTok, double the Opus 5.5 rate, defaults to `high` effort on the Claude API, and has a June 2026 knowledge cutoff. Claude Sonnet 5.6 costs $2 / $10 per MTok, half the Opus 5.5 rate, defaults to `medium` effort, and has an October 2026 cutoff.